Enterprise-managed authorization is Claude's central authorization for MCP connectors, and one of its effects concerns the moment when people get access. According to Anthropic's Claude changelog, "People get connector access automatically on first login". The connectors in question are provisioned by admins through the organization's identity provider.